User messages and system messages remain valid places for trusted files in a Claude conversation. A user message can hold a file that the user expects Claude to follow. A system message can hold an instruction file that only the developer controls. The restriction to `tool_result` blocks applies to files others can edit that the user would not expect Claude to trust.